Marek is adding a feature to his open-source coding agent. Today it loads instruction folders only from the user's disk, and he wants folders from connected MCP (Model Context Protocol) servers to appear next to them. He is looking for hosts, meaning applications that connect to MCP servers, that have tried this. The MCP Skills Extension, SEP-2640 (created 2026-04-23), covers the case and lists four prototype hosts that read `skill://` resources and surface those skills alongside filesystem skills. Three are linked as pull requests: gemini-cli (olaservo/gemini-cli#1), fast-agent (evalstate/fast-agent#815) and codex (olaservo/codex#1). The fourth is Claude Code, which the SEP described as prototyped internally at Anthropic and not yet public. Marek can study the three linked pull requests, bearing in mind that they are prototypes, but the SEP links no Claude Code implementation.